**Q: What happens if an email doesn't clearly fit any bucket in the Small Business plugin's inbox-manager?**

The owner sees it. The inbox-manager skill in Anthropic's Small Business plugin sorts email into "Needs you," "Drafted" and "Handled," and for anything that cannot be classified it tells Claude to choose "Needs you," the bucket for items requiring the owner's personal attention. The skill also tells Claude to say plainly that it was unsure. The triage rules state the reason in one line: "Under-filing is cheap; over-filing loses a customer."